Out of habit, a veteran estimator pads every time estimate with a plus-or-minus margin. Reviewing an internal cost sheet for a shaft, he notices one operation shows a single figure with no margin and asks why nobody added the usual cushion.

That sheet came from the quote-build skill in Anthropic's Claude for Manufacturing plugin, which forbids the habit. Its rule is that "a range never comes from a percentage band nobody measured," and it describes "±15%" with no source as "an invented number with a plus-minus sign."

Low and high machine-hour bounds must instead name what produced them: recorded work orders, the CAM and feature calculations bounding each other, the cutting data's own spread, or named assumptions. Where a routing has no recorded actuals for that operation, the skill prints a single point marked "no spread available".